The grant-rfp-writer skill in Anthropic's Small Business plugin screens a daily opportunity feed before anything reaches the business owner. It runs six checks, cheapest first:

1. Eligibility category: entity type and set-aside status, which kills most of the list.
2. NAICS or program area: whether this is the work the organization does.
3. Geography: place of performance or service area.
4. Dollar size against realistic capacity, both floor and ceiling.
5. Deadline feasibility.
6. Incumbent presence.